Wen is writing a handover note for the colleague who will look after the company's customer forum during her leave. The forum is a Gainsight Customer Community connected to Claude, and she wants the note to spell out the exact names of the tools on the administrative side, so that her colleague recognizes them.

The connection comes from Gainsight (Customer Communities), the Claude marketplace plugin also known as the Gainsight Community MCP. Of the 13 tools on its listing, four carry the `admin_` prefix:

- `admin_community_structure`
- `admin_moderation_overview`
- `admin_recognition_overview`
- `admin_user_overview`

Three of the four names end in `_overview`, and `admin_community_structure` is the exception. The plugin's other nine tools begin with `analytics_` or `search_`, so these four are the complete admin group for Wen's note.